**`ui.render` `refused:` lines before Claude Code v2.1.307**

On Claude Code releases before v2.1.307, a `refused:` line for a mod's `ui.render` hook had a broader meaning than it has on later ones. For any render site, it reported any tree that didn't validate, not only a tree over a size limit. For the `Pane` and `AbovePrompt` sites, the line ended with `; the engine drew its own`. If you run one of those releases, read the reason in the line and fix what it names.